**Q: What kinds of macOS Meeting SDK questions does the Zoom plugin for Claude expect people to bring?**

Three patterns are listed in `skills/meeting-sdk/references/macos.md`, the "Meeting SDK (macOS) Pointers" file of the partner-built Zoom plugin in Anthropic's `knowledge-work-plugins` repository:

- "How do I choose default UI vs custom UI?"
- "How do I handle start/join flows with host privileges?"
- "Which service/controller delegates must be registered first?"

They cover the choice of user interface, the flows for starting or joining a meeting when host privileges are involved, and the order in which delegates get registered. The file calls these common question patterns, and it names `../macos/SKILL.md` as the place to start for macOS Meeting SDK questions.